**Q: Will the `build-mcp-server` skill just hand me a neutral menu of deployment options and leave the choice to me?**

No. In Phase 2, the skill from Anthropic's mcp-server-dev plugin tells Claude to "Be opinionated" and recommend one path, based on your answers about the use case. Its default is a remote streamable-HTTP server: a hosted service that speaks the Model Context Protocol (MCP) over streamable HTTP. The skill calls this the recommended path for anything wrapping a cloud API. The condition for departing from it is specific. Claude is to choose the remote server unless the server must touch the user's local machine.